**Why do so many Agent Skill names end their first word in "-ing"? I keep seeing `testing-code` and the like.**

That pattern is gerund form, a verb plus -ing, and it is the style Anthropic suggests considering when you name an Agent Skill. The reasoning is that a gerund clearly describes the activity or capability the Skill provides. Good examples:

- `writing-documentation`
- `managing-databases`
- `analyzing-spreadsheets`
- `processing-pdfs`
- `testing-code`

Each one leads with the activity and then names what it acts on. Treat this as a suggestion, because noun phrases and action-oriented names are acceptable alternatives. Whichever style you choose, the `name` field in `SKILL.md` must stick to lowercase letters, numbers and hyphens.